For an accurate object count from a picture, a prompt can tell Claude to count twice in different ways. The first pass identifies every unique object individually and gives it a number. The second pass verifies the total with another method, for example moving row by row from left to right, beginning at the bottom-left corner. Applied to a photo of marbles, this structure led Claude to the right answer of 12. The Claude Academy course on Claude with Google Cloud's Vertex AI calls the technique step-by-step analysis.